Full agent records flood the screen whenever the maintainer of an insurance-quote chatbot lists them, though all she needs is each ID and name. The Anthropic CLI (`ant`) has a global `--transform` flag that applies a GJSON path, a compact syntax for picking fields out of JSON, to the response.

```sh
ant beta:agents list --transform '{id,name}' --format jsonl
```

On list endpoints the path runs against each item, so she writes it as though looking at one agent and ignores the envelope around the items. The exception is `--format raw`: combined with it, `--transform` applies to the whole page. An explicit format is also needed when listing at a terminal, because without `--format` the list opens the interactive `explore` view, which ignores `--transform`.